**Q: We're considering a pretty edgy brand name. I assume the claude-for-legal clearance skill will flag it as scandalous or immoral?**

It is told not to. The `/clearance` skill in Anthropic's ip-legal plugin carries a note on scandalous and immoral marks: after *Matal v. Tam* (2017) and *Iancu v. Brunetti* (2019), the USPTO no longer refuses registration on those bases. According to the skill, the statutory bar that survives in this zone is false connection under §2(a), which concerns a mark falsely suggesting a connection with a person, institution or national symbol. Claude is instructed to apply that bar and not to flag under the struck-down ones. Your name would still go through the skill's other knockout categories, such as descriptive or deceptive.